**Q: I figured each agent in a workflow run gets its own isolated filesystem. Do I need to copy files between them?**

No copying is needed, because the filesystem isn't per agent. In Claude Managed Agents (beta), a workflow run executes a program that runs many agents, each in its own session thread, and all of those threads work in the session's sandbox. Every thread works with the same files. If the session mounts a memory store, its files are included.

What stays separate is conversation history, since each thread has its own. For example, notes that one thread writes to a file in the sandbox are there for another thread to read, while the first thread's messages are not part of the second thread's history.